**Sending a version and a workspace ID when listing skills in the Claude API**

A request that lists skills through the Claude API can carry a version string, such as `2026-10-21`, and a workspace ID. Both travel as HTTP headers on `GET /v1/skills` (List Skills), both are strings, and the endpoint marks each of them optional. The version goes in the header `anthropic-version`, while the workspace ID goes in `anthropic-workspace-id`.